**Finding the text of a deployment's initial user message**

To see the wording that a Claude Managed Agents deployment sends in a user message right after each session is created, look at that message's text content block. In the Anthropic Terraform provider, the block carries one attribute and no others: a read-only String called `text`. The `anthropic_beta_deployment` data source places this block at `initial_events.user_message.content.text`, so the name `text` appears twice in the full path to the string.

```text
initial_events.user_message.content.text.text
```